**Questions and answers on tests and examples in anthropic-sdk-rust**

These answers follow CLAUDE.md, the contributor file of anthropics/anthropic-sdk-rust, the repository of Anthropic's Rust SDK for the Claude API.

*Where do hand-written tests go?*
They form a single binary, `tests/helpers.rs`, with one folder per subject. Fakes and fixtures that tests share are in `tests/common`.

*Can a test have its own file?*
Only when it sets process-wide state.

*What is a tripwire?*
It is a test that fails, and never a build of the library that fails. Code handles a generated variant, field or enum value that it doesn't name the way it handles an unknown one, using `_` or `..`. The lists are then checked by `src/helpers/tripwires/mod.rs`. When a list is private to its module, a test named `tripwire_…` beside the list does the checking.

*Why are some tripwires marked `#[ignore]`?*
The mark goes on any tripwire that a change of the API can set off. It keeps the test from failing a pull request, or a branch that has an early version of the API. The test's name or module contains `tripwire`.

*Who runs the ignored tripwires?*
The script `./scripts/tripwires` does. CI runs it on `synced/published` only, so anyone who changes a list should run it by hand.

*How many examples does the repository keep?*
Few, and short ones, at about one for each helper. An example begins with one `//!` sentence and the command that runs it, and it has an entry in `Cargo.toml`.

*Does a new cargo feature need a record anywhere?*
Yes. It gets a row in `src/lib.md`.